**Starting a session for an agent on a retired model**

To run a session with an agent whose model has been retired, code can supply a supported model at session creation, and that model takes the retired one's place for that session. This mechanism in the Claude Managed Agents beta is the session override. The reverse isn't accepted: putting a retired model into a request is rejected with a 400 error, whether the model is being set on the agent or in the override.